**Dynamic workflows in Claude Managed Agents**

Dynamic workflows let an agent in Claude Managed Agents (beta) take on work that has many pieces. The agent writes a workflow, which is a program that runs many agents in phases and combines what they return. The server executes that program in the background as a workflow run, and meanwhile the agent keeps working or ends its turn. Since the agents in a run can work simultaneously, a long task can finish sooner than it would with one agent doing each piece in turn. The feature belongs to the `multiagent_20261001` type, which Amazon Bedrock doesn't offer.